If a model's response delivers nothing for five minutes, a self-hosted Claude Managed Agents server with default settings abandons that attempt. If the model call as a whole, counting its retries, runs for twenty minutes, the server cancels it. The silence window is adjusted with `limits.stream_idle_timeout` (`CMA_LIMITS__STREAM_IDLE_TIMEOUT`, default `5m`). The overall duration is adjusted with `limits.model_call_timeout` (`CMA_LIMITS__MODEL_CALL_TIMEOUT`, default `20m`).